Splitting 180,000 short Claude prompts for asynchronous processing takes at least two submissions, because one submission stops at 100,000 requests; it takes more if either would exceed 256 MB. When the two are created on different days, their results also lapse on different days, since each one's answers can be retrieved for 29 days from its own creation. The 100,000-request cap, the 256 MB cap and the 29-day window are the per-batch limits of the Claude Message Batches API.